**Delete Skill on Microsoft Foundry**

Microsoft Foundry exposes Claude's beta Delete Skill endpoint under the host `$ANTHROPIC_FOUNDRY_RESOURCE.services.ai.azure.com`, with the path `/anthropic/v1/skills/$SKILL_ID`. The curl example authenticates by sending the value of `$ANTHROPIC_FOUNDRY_API_KEY` in a header named `api-key`, and it sets `anthropic-version` to `2026-10-21`.

```bash
curl https://$ANTHROPIC_FOUNDRY_RESOURCE.services.ai.azure.com/anthropic/v1/skills/$SKILL_ID \
    -X DELETE \
    -H 'anthropic-version: 2026-10-21' \
    -H "api-key: $ANTHROPIC_FOUNDRY_API_KEY"
```